**Testing the Postgres connection of a Claude apps gateway**

PostgreSQL backs the device sign-in flow of Claude apps gateway, the self-hosted gateway for Claude Code, so exercising that flow also proves the database can be reached and written to. A working setup answers with six fields: `device_code`, `user_code`, `verification_uri`, `verification_uri_complete`, `expires_in`, and `interval`. A failure at this step points to an unreachable database or a role without write access, which makes the connection string and the role's grants the things to inspect. The request is the device authorization check, second of three, with `<gateway>` replaced by the gateway's hostname:

```bash
curl -s -X POST https://<gateway>/oauth/device_authorization | jq
```